Engineers at a travel company run an itinerary builder on Claude Platform, while the marketing staff use Claude Enterprise. The company wants both under a key it holds in AWS, and the developer in charge assumed everything already stored would simply move over.

With customer-managed encryption keys (CMEK) on AWS KMS, each product has its own preparation. On Claude Platform, CMEK needs a workspace that retains data. A new workspace is the better choice, because data that already exists stays under Anthropic's key, so the itinerary builder's earlier data would remain where it is. Attaching a key to a workspace also can't be undone: the key can't be removed or replaced afterward.

On Claude Enterprise, CMEK turns some features off and changes others. The marketing side should learn which ones are affected before the setup starts.